Plugin updates in Claude come from the plugin's source, either a marketplace or Anthropic's directory. Once a new version syncs from that source, it reaches your account automatically, and there is nothing to accept. Claude Science plugins have one caveat: when an update to one of them adds a website, you still receive the update, but the new site may not work until it's allowed.